**Questions and answers on Claude Md Composer**

*What kind of product is Claude Md Composer?*
It is a plugin in the Claude marketplace for working on CLAUDE.md files, which the listing refers to as memory files. The listing credits it with auditing, composing, and refactoring those files, and it carries an "Add to Claude" link.

*How does it arrange memory files?*
The listing says that files are kept organized across a hierarchy with four levels. Enterprise comes first, followed by project, then user, and finally local, written as enterprise → project → user → local.

*What would a user say to call on it?*
The plugin's skill, `claude-md-composer`, has a description that says to use it when the user says certain things. Three of the quoted phrases are requests that name an operation: "compose a CLAUDE.md", "refactor CLAUDE.md", and "audit my CLAUDE.md". A fourth is a complaint about length: "my CLAUDE.md is too long". The description as shown trails off after those four, so other phrases may follow in the full text.

*Does the plugin follow a named method?*
Yes. The listing calls it the 'recipe book, not filing cabinet' pattern and pairs it with keeping memory files scannable and token-lean as well as organized across the four levels.